# Decision guide: restricting subagents in Claude Code

Subagents are the specialized assistants that Claude starts with the Agent tool. The control to use depends on what you want to stop.

**Claude should not start a particular subagent.** Add one rule per subagent to the `deny` array in your settings. The format is `Agent(subagent-name)`, using the value of the subagent's name field, and it covers built-in and custom subagents alike:

```json
{
  "permissions": {
    "deny": ["Agent(Explore)", "Agent(my-custom-agent)"]
  }
}
```

**You prefer to set that on the command line.** The `--disallowedTools` flag takes the same format:

```bash
claude --disallowedTools "Agent(Explore)"
```

**The subagent may use a tool, but only for some operations.** Choose a `PreToolUse` hook, a command that validates an operation before it executes. It gives more dynamic control over tool usage, permitting certain calls to a tool and blocking others.

Once you choose a hook, decide where to define it:

| Location | Reach |
| :- | :- |
| The subagent's frontmatter | Runs only while that subagent is active |
| `settings.json` | Session-wide, and also fires inside subagents |

Pick frontmatter for a rule that belongs to one subagent. Pick `settings.json` when the main conversation and its subagents should face the same check: `PreToolUse` and `PostToolUse` hooks defined there fire for a subagent's tool calls just as they do in the main conversation.

Before adding a hook, look at what already applies. Tool event hooks from settings files, managed policy settings, and plugins all take effect inside subagents.